**New to this: my Claude Fable 5.2 conversations get long. How do I shrink the history without hitting the invalid thinking block error?**

Two approaches avoid the error. One is context editing. The other is compaction, provided it keeps no earlier turns after the summary.

The error exists because Claude Fable 5.2 uses preserved thinking: if your code changes the system prompt, the tools, or an earlier message, the thinking blocks after that change turn invalid, and by default the Messages API rejects the request.

Outside of those two approaches, treat the history as append-only, meaning you add new content at the end and leave what is already there untouched. That habit has two benefits: your cache hit rate stays high, and none of the model's thinking gets dropped.